A board-game publisher is deciding how its rules-explainer assistants should be edited. One proposal is a web form for the game designers. The other keeps definitions in a Git repository, with a build job pushing them out on every merge. The engineer wonders whether both should guard against overlapping edits.

For agents in Claude Managed Agents (beta), the answer differs, and it turns on the optional `version` field of an update. With `version`, the update applies only if the agent is still at that version, and a mismatch returns a 409 error. That is the recommended default for interactive callers such as the web form.

Omitting `version` applies the update unconditionally. This fits a declarative apply loop in which the loop owns the agent, and a CI job syncing checked-in agent definitions is that case. There, concurrent writes to the same field resolve silently in favor of the last one.